**`"drop_block"` as a test-calibration setting**

`"drop_block"` is a value of `thinking.block_binding.prefix_mismatch_behavior` on the Claude API, sent with the beta header `thinking-binding-controls-2026-08-01`. When you check that a prefix check test is able to fail, it makes the response list every invalid thinking block instead of stopping at the first. Run the session through your own code on a model with preserved thinking, such as `claude-haiku-5-5`, use prompts that make it think, and alter something deliberately. Dropped blocks appear in `input_transformations`.

```json
{
  "thinking": {
    "type": "adaptive",
    "block_binding": {
      "prefix_mismatch_behavior": "drop_block"
    }
  }
}
```